Periodic audits are how Anthropic checks compliance with its safeguards for organizations serving minors, meaning organizations that let minors interact directly with products incorporating Anthropic's API(s). The safeguards cover additional technical measures, regulatory compliance, and disclosure requirements. If an organization has a high violation rate and has not implemented the safety recommendations, Anthropic may ask it to implement them.